# Glossary: hooks, events and runner signals touched by Claude Code 2.1.348

Each entry names an identifier or screen and what Claude Code 2.1.348 (December 15, 2026) did to it.

**`attachments`**
A part of the input that `UserPromptSubmit` hooks receive, added in this release. It covers the images and documents that the user sent along with the prompt. Every image has a file path.

**`ui.offer`**
An event for mods. The release made it also fire before a prompt suggestion is generated, which gave a mod the chance to decline that suggestion.

**`place: "toast"`**
What a mod matches in order to hear only toasts from `ui.offer`. A mod with no interest in prompt suggestions uses it to leave them out.

**`spawn-runner` hook slots**
Part of the self-hosted runner. The release added orchestrator metrics that reveal when all of these slots are busy.

**Unreported failures**
Failures on a self-hosted runner that could not be reported to Anthropic. The new orchestrator metrics made them visible.

**Admin details**
Information about a self-hosted environment in Claude Code on the web. An improvement made it call attention to sessions that sit in the queue while no runner is connected, and to sessions that failed to start and are waiting to retry.

The first three entries matter to people who write hooks or mods. The last three matter to people who operate self-hosted runners.